**Developer > Configure Third-Party Inference… for Google Cloud's Agent Platform**

**Developer > Configure Third-Party Inference…** opens the in-app configuration window of Claude Desktop on 3P. An administrator setting up Google Cloud's Agent Platform (formerly Vertex AI) opens it on an evaluation device and works through three parts:

1. In the **Connection** section, set **Inference provider** to **Vertex AI**.
2. Fill in the connection fields of the **Vertex AI credentials** card.
3. Under **Models**, add at least one **Model list** entry with the publisher model ID, for example `claude-sonnet-5`.